"Who actually makes the key, us or them?" a backend developer asks while setting up an invoice-processing product for a construction firm that wants to hold its own encryption key.

On Claude Platform, Enterprise Frontier Safeguards (EFS) splits the work among three parties. The construction firm creates a new key in its own cloud account, using AWS KMS, Google Cloud KMS or Azure Key Vault, and sends the key's details to the invoice vendor. The vendor, as the platform company whose product runs on Claude, registers that key with Anthropic. Anthropic then uses it to encrypt certain data at rest.

The vendor's developer does not create the key, and the customer does not register it. Registration takes the Organization Admin role and an Anthropic-approved user profile for the customer. During the beta, the vendor speaks with its Anthropic account team before registering.